**How to write a handover note for a project that runs on Claude Mythos 5**

When a project changes owners, the incoming developer needs to know how long the model remains available and where its safety record is kept. These steps cover a project on Claude Mythos 5 (`claude-mythos-5` on the Claude API).

1. **State the access condition.** Claude Mythos 5 is available only to organizations verified through Anthropic's verification programs. An organization requests access by applying to the program that covers its use case, for example the Cyber Verification Program.

2. **Look up the model's standing on the day you write.** Open "Model deprecations" at https://platform.claude.com/docs/en/about-claude/model-deprecations. It tells you whether Claude Mythos 5 is still active and what Anthropic has committed to about its retirement. Put the link in the note so that the next owner can repeat the check.

3. **Copy the retirement wording exactly.** For Claude Mythos 5 it is "Not sooner than June 9, 2027". That date is the earliest possible retirement, so do not shorten it to "retires June 9, 2027".

4. **Link the system card.** Safety evaluations for Claude Mythos 5 are published at https://www.anthropic.com/claude-fable-5-mythos-5-system-card. Mention that the card also covers Claude Fable 5, so that the reader is not puzzled by the second name.

5. **Say what else the card holds.** Next to the evaluations, it sets down the deployment decisions for both Claude Fable 5 and Claude Mythos 5. A successor who is asked how the two models were deployed can start there.

6. **Name the newer model.** Claude Mythos 5.2 is the current Mythos model, and a migration guide describes what changes when moving to it from Claude Mythos 5.